**Q: Our prefix check failure test passed on Claude Fable 5.1, so we're safe to send production traffic to Claude Fable 5.2, right? We use the MCP connector, if that matters.**

It matters. Running the test against your current model, Claude Fable 5.1 or Claude Opus 5.5, is the right first step for finding mid-conversation edits to `system`, `tools`, or earlier messages, which cause 400 errors on Claude Fable 5.2 when thinking blocks are sent back.

If you use the MCP connector without pinning a server's tool list, also run the test against `claude-fable-5-2`. A tool list that changes between requests counts as an edit for Claude Fable 5.2 thinking blocks. It doesn't count for Claude Fable 5.1 or Claude Opus 5.5 blocks, so your passing run couldn't reveal that case.